Global cross-region inference from C# on Amazon Bedrock (`bedrock-runtime`) comes from setting `Model` in `MessageCreateParams` to a `global.` ID. The client needs AWS credentials first, and a `?? throw` guard stops the program with an exception when none are configured. For models numbered 4.6 or lower, keep the SDK pinned below the major version that defaults to API version `2026-10-21`, which can cause 400 errors. The pieces are `AnthropicBedrockCredentialsHelper.FromEnv()` and `AnthropicBedrockClient`:

```csharp
using Anthropic.Bedrock;
using Anthropic.Models.Messages;

AnthropicBedrockClient client = new(
    await AnthropicBedrockCredentialsHelper.FromEnv()
    ?? throw new InvalidOperationException("AWS credentials not configured.")
);

var response = await client.Messages.Create(new MessageCreateParams
{
    Model = "global.anthropic.claude-opus-4-6-v1",
    MaxTokens = 256,
    Messages = [new() { Role = Role.User, Content = "List three colors." }],
});
```